Claude Opus 5.5 and Claude Sonnet 5.5 are the two Claude models that power agentic work at Magnific, the AI creative platform that relaunched from Freepik in April 2026. According to Anthropic's case study, they run both the Magnific Agent, which takes enterprise teams from a brief to finished assets, and Spaces, which is Magnific's node-based creative canvas.